`streamResponse(to:)` is the `LanguageModelSession` method that returns a response incrementally. It works with Claude through Claude for Foundation Models, a beta Swift package for the server-side language model API in Apple's Foundation Models framework on the OS 27 betas. The stream is read with `for try await`, and each element is a cumulative snapshot of the response. In the code, `session` is a `LanguageModelSession` created with a `ClaudeLanguageModel`.

```swift
let stream = session.streamResponse(to: "Summarize today's top science stories.")
for try await partial in stream {
  print(partial.content)
}
```